Which way of handing over a customer's OAuth access token survives a stray `ANTHROPIC_API_KEY`? In Linked billing (Claude Platform OAuth, beta), a single-tenant deployment may call Claude with a token that bills only its own customer while an API key sits in the environment. Reading the token from `ANTHROPIC_AUTH_TOKEN` lets the key displace it. The approach that puts only the token on the request is to supply it to the Anthropic SDK client at build time, as the client's authentication token.